To get a written record of how a privacy team practices, the privacy-legal plugin questions the user and reads their documents. A privacy policy, a data processing agreement (DPA) template and one reference privacy impact assessment (PIA) supply the material, and the result is a CLAUDE.md practice profile. The skill that carries this out is cold-start-interview, published by Anthropic in the anthropics/claude-for-legal repository on GitHub.